A bakery owner's nephew built her a small chat assistant with Claude on Google Cloud's Vertex AI. At five in the morning she asks it what time it is right now, so that she can plan when the sourdough comes out, and it cannot give her the hour and minute.

This is a known limitation described in the Claude Academy course "Claude with Google Cloud's Vertex AI": without a tool, Claude might know the current date, but it does not know the exact current time. Even the date is only a "might". The fix taught in the course is a custom tool, meaning an ability that the developer builds and lets Claude call. The nephew should add a "get the current date time" tool, which gives Claude both the current date and the exact time, so that the assistant knows when "now" is.